`id` and `name` are two String attributes on each item returned by `anthropic_beta_rbac_groups`, a data source in the public beta Anthropic Terraform provider. The `id` attribute holds the ID of the RBAC (role-based access control) Group, and `name` holds the name of that group. The name is not uniqueness-enforced, so more than one group can carry the same `name` value. Both attributes are read-only.